Twenty buckets come back per page, with the most recent at the top, when you list customer-owned storage for Enterprise Frontier Safeguards (EFS), a Claude Platform beta. A larger page of up to 1,000 is available by passing `?limit=`. To continue past the end of a page, copy `next_page` from the response and send it as `?page=`. The Admin API endpoint that behaves this way is:

```text
GET /v1/organizations/external_storage
```